**A vendor's reply shouldn't stand alone as a message**

A vendor answers a question while a slow tool call is still pending, and the application wants Claude to see the reply. Sending the bare reply as an entire `user` message is what to avoid, since Claude sometimes mistakes outside text for the pending call's result. The code should also say that the words came from the vendor. This is how relayed outside text is handled with async tools on the Claude Messages API.